**Two designs for a bookshop's finder**

An online bookshop is choosing between two mockups. In both, a visitor types something like "a funny novel for my dad, who loves sailing." Design A shows matching titles from the shop's catalog. Design B shows those titles together with whatever Claude writes in reply, with no restrictions.

The two designs get different classifications on Claude Platform, which labels offerings promptable or non-promptable according to what end customers can do. A retail shopping assistant that returns matching catalog listings is non-promptable because of limited output, even though end customers describe what they want in their own words. That covers design A. A shopping assistant that returns Claude's unrestricted replies alongside catalog listings is promptable, which covers design B. The search box is identical in both mockups, so the shop decides its classification by choosing what comes back to the visitor.